An agent that reads Sentry issue titles can meet a prompt injection there, meaning text written to steer the agent, and the damage it can do is bounded by what the OAuth grant allows. With read-only access, the worst outcome is the injected instruction reading data the on-call engineer already had access to. Approving **Triage Issues** raises the stakes, since issues could then be resolved or reassigned. For this reason the production notes in `managed-agents/sentry/skill.md`, the Sentry triage Managed Agents quickstart in anthropics/claude-quickstarts, tell operators to keep the grant read-only.